**I just installed the HR plugin from Anthropic's knowledge-work-plugins repo, and it looks as if a few tool categories come with nothing set up out of the box. Am I reading that correctly?**

You are. Three of the seven connector categories in the `human-resources` plugin have no included MCP server: ATS, HRIS and compensation data. For those three the plugin names only other options, such as Greenhouse for ATS, Workday for HRIS and Pave for compensation data. The remaining four categories, calendar, chat, email and knowledge base, each come with at least one included server. Because the plugin is tool-agnostic, any MCP server in one of the three empty categories works once you connect it.